A craft brewery's batch scaling tool runs on Claude Haiku 4.5 (`claude-haiku-4-5-20251001`). Its developer put 8000 in both the reasoning allowance and the response limit, then noticed that the returned reasoning text looked far shorter than the allowance anyway.

The allowance is `budget_tokens`, part of the Claude API's legacy manual extended thinking. It has to be less than `max_tokens`, so that tokens remain for the answer; the exception is a request that uses interleaved thinking. A valid pair looks like this:

```json
{
  "model": "claude-haiku-4-5-20251001",
  "max_tokens": 16000,
  "thinking": {"type": "enabled", "budget_tokens": 8000},
  "messages": [{"role": "user", "content": "Scale this stout recipe from 20 L to 1,200 L."}]
}
```

The short text has its own explanation. The budget covers the full thinking, while the response returns a summary of it. The number is also a target that Claude aims for, so the tool shouldn't treat 8000 as a strict cap.